Engineers using a C# plug-in for a bridge-design program ask Claude about steel specifications, which a lookup returns as large tables. Having seen Python code that tags such results for caching, the plug-in's author tries to do the same and can't find the object to edit.

The object is out of reach in C#. The C# SDK's tool runner (beta) does not currently support modifying tool results before they are appended to the conversation. It constructs the `tool_result` block, the wrapper that carries a tool's output back to Claude, internally and offers no hook to alter it. Adding `cache_control`, the marker that enables prompt caching, to that block therefore isn't possible through this runner.

The Python example works because that SDK hands over the block through `runner.generate_tool_call_response()`. TypeScript does likewise with `runner.generateToolResponse()`.